A hospital research fellow has entered the details of his drug idea, but the stage that looks for similar trials stops with an error about a missing server. He asks if he can skip the setup and carry on some other way.

The clinical-trial-protocol-skill, from the anthropics/life-sciences repository, provides no other way. It requires an MCP server for protocol research, and its error handling states: "No fallback available - MCP server is required for protocol research". The problem is detected in Step 1, the step that researches similar trials, FDA guidance and published protocols. When the server is unavailable, the skill displays an error with installation instructions and lets the user retry after installing it. He should follow those instructions, install the server, and retry. Step 1 belongs to both Research Only and Full Protocol modes, so switching modes won't avoid it.